**So my helper finished its job. How is it supposed to tell the lead? Just end its turn?**

In the async subagents example of the Claude Cookbook recipe "Async multi-agent orchestration" (June 2026, Python SDK), a helper reports by calling the `send_message` tool with the lead as recipient. The shared message hub puts the text in the lead's inbox, and the tool result confirms delivery:

```
[helper1] send_message({'recipient_ids': ['lead'], 'content': 'done, slept 1s'}) → delivered to ['lead']
```

Afterward the helper stays around for further instructions by calling `wait_for_message`. In the sample run with `claude-opus-4-8`, every one of the three helpers made exactly three tool calls: one `sleep` (the demo's stand-in for real work), one `send_message` and one `wait_for_message`.